At a regional hospital-supply distributor, the purchasing lead refuses to approve yet another separate software invoice, and the IT lead wants every new tool's permissions handled where the company's cloud permissions already live. The developers, meanwhile, want Claude to draft supplier emails and would prefer the API that Anthropic itself runs.

Claude Models on Google Cloud (Anthropic managed) answers all three wishes. Anthropic operates this Claude API, and the distributor reaches it through one of its Google Cloud projects. The application authenticates with Google credentials. Google Cloud IAM, Google's identity and access management system, decides who may use it. Charges go through Google Cloud Marketplace billing.

The parenthetical in the name matters when the team signs up. "Anthropic managed" is this offering, while "Google managed" refers to Claude on Vertex AI, a separate service that Google operates.